Agent creation on a self-hosted Claude Managed Agents server follows the same steps as on Anthropic's hosted service, with your client pointed at the server. The SDK and the `ant` CLI get the server's address from the `ANTHROPIC_BASE_URL` environment variable. Raw HTTP requests need an edit: put `$ANTHROPIC_BASE_URL` in the URL where `https://api.anthropic.com` stands. Your server can refuse the model that you pick for the agent. The new agent's ID is one of the two IDs that a session requires, together with an environment ID.